Support staff at a wedding-planning chatbot company asked for a "renew now" button for stuck accounts. The developer wired it to `refresh_connection(connection_id, force=True)`, from Anthropic's Python sample for Linked billing tokens (Claude Platform OAuth, in beta), and the stuck accounts still raise an error. The order of steps inside the per-connection lock explains it:

```python
tokens = load_tokens(connection_id)
if tokens.on_hold:
    raise hold_error(connection_id, f"Reason: {tokens.hold_reason}.")
if not force and tokens.expires_at - time.time() > REFRESH_MARGIN_SECONDS:
    return tokens.access_token, tokens.expires_at
```

`on_hold` means the refresh token might already have been used, and `hold_error` builds a `RefreshOnHoldError`. That check runs first. Only afterwards comes the early return for tokens with more than 600 seconds left, then building the request, saving a held copy, the POST, and saving the new tokens. `force=True` skips the 600-second shortcut and nothing else. A held connection fails even when its access token has plenty of time left.